**Two different account IDs in CloudTrail both seem to be Anthropic. Is one of them wrong?** *I expected a single account for Enterprise Frontier Safeguards.*

Seeing two is expected when you use both an Amazon S3 bucket and a customer-managed key with Enterprise Frontier Safeguards (EFS, in beta on Claude Platform). Each has its own place:

- **Bucket:** `804820989669` is the account named in the Claude Console's setup files. It should be the caller on `AssumeRole` calls into the IAM roles that your setup created, visible in **Event history** in `us-east-2`.
- **Key:** `915198916910` is the `userIdentity.accountId` on Anthropic's calls to your key, along with a `userIdentity.principalId` that ends in `:anthropic-cmek`.

For any caller that matches neither these identities nor your own team's key use, contact your Anthropic account team.